On Amazon Bedrock, zero data retention (ZDR) for end customers, meaning your company's customers, is set up account by account: each AWS account that serves end customers needs its own setup. Some of the work may be finished already. If you accepted the same version of the terms that Anthropic's Verification Portal shows, a second acceptance isn't needed. AWS might also have turned on ZDR for some of your accounts, and your Anthropic account team is who to ask about which ones.